Deciding per request whether a customer or the platform itself pays for Claude is possible on `/v1/messages` and `/v1/chat/completions`. Work sent through Claude Managed Agents or the Message Batches API can't yet be charged this way. An app can therefore end up with a mix of customer-billed features and others, and its customers should be told exactly which features land on their Claude Console organization's bill. Claiming that everything does is only appropriate when it really does. This per-request choice of payer belongs to linked billing, a beta feature from Anthropic.